**Model catalog support in Claude Desktop**

Model catalog support was added for third-party (3P) deployments in Claude Desktop v2.110.0 (2026-09-15). Model names, descriptions, and thinking or effort options in the model picker began to follow Anthropic's published Claude Code model catalog, matching what first-party users see, while the configured model list and order stayed unchanged. By default the app fetches the signed catalog from `downloads.claude.ai` every 5 to 15 minutes. If that host cannot be reached, it keeps the last catalog it fetched, or the copy bundled with the app.